Emails, phone numbers, roles, growth signals, tech stack details, business events and website changes are seven kinds of business data that a Claude user can reach by looking up a company or an individual professional. The tool that offers this lookup, which its listing says works for any company or professional, is the Vibe Prospecting plugin from the Claude marketplace.